**Checking my memory of the Zoom plugin's React Native `joinSession` example: audio and video settings sit in their own nested objects rather than as top-level flags, and the idle timeout is in minutes, correct?**

Correct on both points. The minimal Video SDK example in the partner-built Zoom plugin (anthropics/knowledge-work-plugins) groups audio settings under `audioOptions`, with `connect` set to `true` and `mute` set to `false`, and video settings under `videoOptions`, with `localVideoOn` set to `true`. The session idle timeout is a top-level field, `sessionIdleTimeoutMins`, expressed in minutes, and the example sets it to 40. These lines appear in the config object passed to `zoom.joinSession`:

```ts
audioOptions: { connect: true, mute: false },
videoOptions: { localVideoOn: true },
sessionIdleTimeoutMins: 40,
```